`STACK.md` is the one generated file in Anthropic's On-Call Kit that maps each abstract capability to the tool a team's Slack channel actually has connected. Each such line is called a capability binding; an example maps "metrics" to "Grafana". The kit's skills, which are markdown instruction files for Claude, never name a specific vendor. They refer only to capabilities: the metrics source, the log store, the pager and the code host.